`"basic"` and `"full"` are the two values of `view`, the option that decides whether a memory's `content` is populated in Claude Managed Agents (beta). A memory is a text document of up to 100KB in a memory store, and `content` is its text. List endpoints accept either value. Reading one memory through GetMemory (`GET /v1/memory_stores/{memory_store_id}/memories/{memory_id}`, `retrieve` in the SDK) defaults to `"full"`, so a single read includes the text.